Inference hooks come first in time, and the Compliance API comes second. In a Claude Enterprise organization, Inference hooks send a governed request (an inference request behind a user's conversation or session) to the organization's AI security server, an HTTPS service that the organization or its security vendor operates. That server can deny the request before the model receives it. The Compliance API operates later, retrieving records so that teams can audit what occurred. Pick Inference hooks for stopping a request and the Compliance API for reviewing events that already happened.